Running `ant auth login --scope org:admin` yields an OAuth access token with the `org:admin` scope, and a workload identity federation rule can supply one as well. A token obtained by either route meets the authentication requirement of `GET /v1/organizations/federation_rules/{federation_rule_id}/workspaces`, the Claude API's beta List Federation Rule Workspaces endpoint. That endpoint returns a rule's workspace enablements and does not accept Admin API keys.